**Will the tool runner throw if an MCP tool returns something Claude can't take?**

One of my Model Context Protocol (MCP) tools sometimes returns a resource link. I expected `toolRunner()` in the Anthropic TypeScript SDK to throw `UnsupportedMCPValueError`, so I was going to catch it there.

**Answer:** That error isn't thrown on this path. When a tool converted by the beta helper `mcpTools()` returns a value the Claude API doesn't support, `anthropic.beta.messages.toolRunner()` gives Claude a tool result flagged `is_error: true`. A resource link counts as such a value, and so does an unsupported MIME type.

The exception you have in mind belongs to two other helpers in `@anthropic-ai/sdk/helpers/beta/mcp`. `mcpMessages()` and `mcpResourceToContent()` throw `UnsupportedMCPValueError` when they meet an unsupported value.